An operations manager at an investment firm is writing a short guide for colleagues who use Claude with the private-equity plugin from Anthropic's anthropics/financial-services repository. They keep asking her when to get help preparing for a call about a target company, and what to type.

Her answer is the `dd-meeting-prep` skill, which is meant to be used before any due diligence meeting or call. Its description lists the phrases it triggers on:

- "prep for management meeting"
- "diligence call prep"
- "expert call questions"
- "customer reference questions"
- "meeting prep for [company]"

In the last phrase, the company's name takes the place of the brackets. The timing follows from what the skill produces: question lists, benchmarks and red flags that are meant to be carried into the meeting.